**Which deployment to name as a Claude fallback on Foundry**

After a fast mode request is refused, the fallback target on Microsoft Foundry should meet two conditions: it is a deployment of a different Claude model, and it lacks the `-fast` marker. The rule exists because, on Foundry, fast mode comes with separate model IDs. Apply it to every entry given to the SDK's client-side fallback middleware and to any retry in your own code.